A marketing agency has a separate Claude Platform workspace for each client, and its copy-drafting service juggles a dozen secrets in a config file, picking one per job. The developer would prefer a single credential that covers them all.

A personal or service account API key scoped to the organization works in several workspaces, namely those where its owner's role allows API use. Because of that, each Claude API request made with the key must name a workspace in the `anthropic-workspace-id` header:

```http
POST /v1/messages
Authorization: Bearer YOUR_API_KEY
anthropic-version: 2026-10-21
anthropic-workspace-id: YOUR_WORKSPACE_ID
content-type: application/json
```

The service now changes the header value per client instead of swapping keys. Workspace IDs appear in the **ID** column of the Workspaces page in the Claude Console. Admin API requests refuse this header, so it should be left out of those.